**Q: Claude tells me which tool it wants, but what maps that to my actual Python code? And what if the name isn't one I handle?**

In a hand-written agent on the Claude API, you supply that mapping yourself with a dispatcher function. Each `tool_use` block in Claude's response has a `name` and a structured `input`. The dispatcher branches on the name, uses the input, and falls through to an error value for names it doesn't recognize:

```python
def run_tool(name, tool_input):
    if name == "create_calendar_event":
        return {
            "event_id": "evt_123",
            "status": "created",
            "title": tool_input["title"],
        }
    return {"error": f"Unknown tool: {name}"}
```

The loop calls it as `run_tool(tool_use.name, tool_use.input)`, where `tool_use` is the block from the response. The hardcoded event stands in for a call to a real calendar service.